A logistics company's new iPhone app for drivers gets a 400 error every time it calls Claude Opus 5.6. The same model answers normally when the backend team calls it with a Developer API key.

The organization has legacy zero data retention (Legacy ZDR), and the app authenticates with App Attest, the method for iOS and macOS apps that call the Claude API from the device. Claude Opus 5.6 is a Covered Model, meaning one that requires 30-day data retention. Under Legacy ZDR, an App Attest app's requests to Covered Models return a 400 error, even if the organization's Developer API keys can call those models with Legacy ZDR.

To allow the app's requests, the team enables 30-day retention for the app's workspace. That setting also applies to Developer API key requests in the same workspace.